**Features that seem to vanish after an upgrade to Claude Enterprise**

The day after a marketing agency upgraded from Claude Team to Enterprise, its admin, Wei, gets complaints: Claude no longer creates files, and Claude in Chrome isn't available.

Some features that are on by default on Team plans may be off by default on Enterprise plans. These capabilities are default-off for Enterprise:

- Skills and, by dependency, Skill creation and Skill sharing (both public and within the organization)
- Code execution and file creation
- Claude Design, Claude Slides, and Claude Docs (in Organization settings > Artifacts)
- Standalone Claude Design at claude.ai/design
- Claude in Chrome

After either a self-serve or a sales-assisted migration, Wei should check the configuration against the agency's preferences and turn on the capabilities it wants.